# Decision guide: TLS and the HTTP client in the Anthropic Rust SDK

The `anthropic` crate, Anthropic's public-beta Rust library for the Claude API, selects its network stack through Cargo features. Find the case that matches your program.

**You have no special requirement.** Keep the defaults from `cargo add anthropic`, which are `rustls`, `log` and `managed-agents`. With `rustls`, the default HTTP client gets TLS from rustls and uses aws-lc-rs as its crypto provider. The `log` default concerns logging only: it passes events to the `log` crate if no `tracing` subscriber is installed.

**You want rustls with a different crypto provider.** Choose `rustls-no-provider`. It works like `rustls`, and your program installs the provider.

**You want the system's TLS library.** Choose `native-tls`.

**You want HTTP/2.** Add `http2`. The protocol is used where the server supports it.

**You want to configure the default client or reuse a `reqwest::Client`.** Enable `reqwest-0_13`. It allows configuring the default HTTP client with reqwest 0.13's own types, or passing in your own `reqwest::Client`.

**You want a different HTTP client altogether.** Leave out `reqwest` and provide your client through the crate's `transport` module.

Two chains of dependence affect these choices. Each TLS feature enables `reqwest`, which by itself is the default HTTP client without TLS. In turn, `reqwest` enables `rt-tokio`, the feature that supplies timeouts and retry delays through tokio's timer, plus the methods that upload from or download to a file. A build that drops `reqwest` no longer gets `rt-tokio` from it, so list `rt-tokio` yourself if you want those timers and file methods alongside your own HTTP client.